**Q: I build web apps from the terminal with Claude Code. Does it connect to the Chrome extension in any way?**

A: It does. On December 18, 2025, Anthropic announced that it had shipped an integration between Claude in Chrome and Claude Code, calling it the extension's most requested feature. The workflow Anthropic described has three parts: you build in your terminal, verify in your browser, and debug with Claude reading console errors and DOM state directly. DOM stands for Document Object Model, the structure of a webpage's elements. The announcement came in the same update that expanded Claude in Chrome to all paid plans.